March 1 is the date given in Anthropic's corporate-legal plugin for two obligations of a Delaware corporation, meaning an entity styled Inc. or Corp. One is franchise tax, figured under whichever of the authorized-shares method or the assumed-par-value capital method yields the lower result. The other is an annual report capturing information on directors and officers. The cited statute, 8 Del. C. §§ 501–502, is marked to be verified as current. These details are the claims of the entity-compliance skill.